Routing approved end customers' traffic on a cloud platform is a question for the vendor's Anthropic account team. The reason is scope: the setting may apply to an entire project, account, or subscription, while only customers that Anthropic approved are meant to get it. Microsoft Foundry, Amazon Bedrock and Claude Models on Google Cloud (Google managed) all share this property of zero data retention (ZDR).